Turning a skill off and deleting it are separate actions in the Claude apps, and on the **Plugins** page each has its own label. For a skill you made or uploaded that is currently on, stopping its use without losing it is **Disable**, and getting rid of it is **Delete**. If you look there for **Remove** on a skill that was shared directly with you and is currently on, you won't find it, because the menu offers **Disable** in that spot.